An overnight job meant to tidy up the memory of a veterinary clinic's scheduling agent did not finish, and Lucía, the contractor on call, wants to learn what went wrong before she tries again.

The job was a dream, which in the Claude API's beta Dreams feature is an asynchronous job that uses past sessions to produce a reorganized version of a memory store. Its `status` now reads `failed`. For a dream in that state, the API describes the problem with `BetaDreamErrorObject`, the object that carries the failure detail.

`failed` is a final status, so waiting will not move this dream back to `running`. Lucía can confirm the status with this call:

```
GET /v1/dreams/{dream_id}
```

The failure detail in `BetaDreamErrorObject` is what she reads to understand why the dream stopped.